On her first week at a logistics firm, a dispatcher is told by a colleague that Claude can take on some of her paperwork. Her company has a Claude Team plan, and she asks how to get started on her own computer.

Installing Claude Cowork takes three steps:

1. Install the Claude desktop app.
2. Sign in.
3. Switch into Claude Cowork mode from the desktop app.

Her plan adds one condition at the sign-in step. On a Team or Enterprise plan, an admin may need to enable Claude Cowork for the organization, so she may have to ask her firm's admin to do that. Anthropic points admins to the Claude Cowork IT admin guide. Getting Claude Cowork running is a one-time setup.